Rerouting rate and escalation rate are two success criteria for support ticket routing, including routing with Claude. Rerouting rate shows how often tickets need reassignment after initial routing; aim for below 10 percent, while top-performing systems reach 5 percent or less. Escalation rate shows how often tickets must move to higher support tiers; strive for below 20 percent, while best-in-class systems reach 10 percent or less. For both, a lower value points to more accurate initial routing.